**Q: My understanding is that Outtake moved from Claude Code to the Agent SDK to get lower-level control without building the plumbing. Fair summary?**

Yes. Outtake prototyped its Recon Agent, an autonomous cyber investigator, in Claude Code and took it into production with the Claude Agent SDK. Jack Hayford, engineering lead for Outtake's agent platform, explained: "We really liked the patterns that Claude Code had introduced, but we needed additional access to the lower level primitives, which we weren't trying to build ourselves."

Anthropic's July 2026 article adds that carrying over skills and patterns from Claude Code meant the team didn't drop any velocity. They gained tighter control over the agent's memory, context, and file system without reinventing the agent loop or session handling.